The "Edit" button, or the pencil icon, on a Claude profile opens it for changes. Open your profile, click either one, make your changes, then click "Save." You may need to click the three dots and then "Edit profile" instead. Adding or changing your name, bio, links, or collections requires a paid plan. If your only paid plan is Team or Enterprise, you may only be able to edit your bio and photo. Claude profiles are in beta on Ultra plans and aren't available in Claude Mobile.